**Curl example for listing a project tag key's values**

*Could someone paste a complete curl command for getting the values of a Claude Enterprise project tag key? I keep second-guessing the headers.*

This calls List Project Tag Values in the project tags Admin API, which is in beta for eligible Claude Enterprise organizations:

```bash
curl https://api.anthropic.com/v1/organizations/apps/project_tag_keys/$PROJECT_TAG_KEY_ID/values \
    -H 'anthropic-version: 2026-10-21' \
    -H 'anthropic-beta: ce-project-tags-2026-10-09' \
    -H "Authorization: Bearer $ANTHROPIC_API_KEY"
```

Set `PROJECT_TAG_KEY_ID` to the tag key's ID, which begins with `tkey_`. Set `ANTHROPIC_API_KEY` to an organization-level Admin API key with the `read:project_tags` scope. The `anthropic-version` header is optional, but `anthropic-beta` is required: without it the request returns `404`.